**Is there any visual view in the Etherscan connector for Claude, or do I only get text back?**

There is a visual option. The Etherscan connector offers an interactive dashboard that renders results as a visual card, which its Claude marketplace listing calls "a clean visual card." Four kinds of results can be shown this way: wallet, transaction, token and contract results. The dashboard is optional, so the connector's lookups do not depend on it. Someone reviewing an address's activity, for instance, could have the wallet results displayed as a card instead of reading through them only as text.